Insider MCP, as described in the Insider One listing in the Claude marketplace, enables AI-powered clients to securely query the Insider One CDP and APIs using natural language. The listing characterizes the access it provides as controlled and read-only. It also states that Insider MCP fully respects the authentication, permission and governance models that already exist.